`trusted_device_enrolled`, `trusted_device_credential_rotated`, and `trusted_device_revoked` are the trusted-device types in the Compliance API Activity Feed. `step_up_authentication_succeeded`, `step_up_authentication_failed`, and `step_up_credential_enrolled` are its step-up verification types. All six belong to the member's account rather than to one organization, so their `organization_id` is `null`. The feed records them only for members whose email address is on a domain that the parent organization has verified.